On a renovation job, a project manager reviews PDF plans every week. Unfinished versions have to be visibly labeled, accepted ones need a clear mark, and his firm also uses its own wording for plans that go back to the architect.

The PDF Viewer plugin from Anthropic's anthropics/knowledge-work-plugins repository can stamp approvals on a PDF. Its labels include APPROVED, DRAFT and CONFIDENTIAL, and it accepts any custom label, so the firm's own wording works too. Stamps are among the markup that Claude proposes during `/pdf-viewer:annotate`, where the manager reviews each batch in the live interactive viewer.

To get a file that he can pass along, he exports the annotated PDF by downloading it from the viewer toolbar.